The optional `refresh` object decides how long an `mcp_oauth` vault credential keeps working in Claude Managed Agents (beta). That credential type stores OAuth tokens for an MCP server. When `refresh` is present, Anthropic posts a `refresh_token` grant to the URL in `token_endpoint` and renews the token before it expires. When `refresh` is left out, which suits a developer who has only an access token with no refresh capability, the credential works until that token expires and the agent then loses access to the server.